**Q: I use a screen reader, and I've managed to get inside an artboard in Claude Design. What keys move me around its layers, and how do I edit text?**

Once you're inside the artboard, Tab goes to the next layer and Shift+Tab to the previous one. Home jumps to the first layer and End to the last.

Return (Enter on Windows) depends on the layer you're on. On a layer that holds other layers, it moves you inside; on a text layer, it starts editing. Shift+Return (Shift+Enter) takes you up one level. When you've finished editing text, press Escape or Tab.

As you move, the editor tells your screen reader what's selected and where it falls, such as "1 of 5."